**Why won't Claude close out every comment thread on my artifact?**

*I told Claude Code to clean up the resolved feedback on my artifact, but a bunch of threads are still open.*

Claude can reply to or resolve a thread on a Claude Code artifact only if you activated that thread. You activate one by sending a comment there with **Send to Claude** selected or by mentioning `@claude`. A thread that nobody activated remains open until a person resolves it on the page, so either resolve those by hand or activate them first.

When your session does reply, readers of the thread see it attributed to you in the form `Claude · via <your name>`. Having Claude read and reply to comments needs Claude Code v2.1.221 or later.